**Q: For the DCF write-up in the initiating-coverage skill's report, I assume Claude just states a WACC and a per-share number. Correct?**

No, more is required. In the equity-research plugin of Anthropic's anthropics/financial-services repository, the Task 5 (Report Assembly) structure has the DCF (discounted cash flow) Analysis explain the methodology and support three key assumptions. WACC, the weighted average cost of capital, comes with a calculation breakdown. Terminal growth comes with a rationale, and terminal margin comes with a justification. The write-up also discusses the sensitivity analysis and then states the DCF value per share.